Early access on Claude Platform works by naming a value on the request. Consider the advisory token total that select models can pace an agentic loop against, known as a task budget. It is not yet part of the standard API, so a Messages API request includes `task-budgets-2026-03-13` to use it. Other experimental features and new model capabilities are opened ahead of their standard API inclusion through the same mechanism, which is called a beta header.